The Claude Tag API (beta, Claude Enterprise only) has two prerequisites besides its beta header. First, Claude Tag, which is Claude working as a teammate in Slack, must be set up with at least one Slack workspace or Enterprise Grid. Second, the caller needs an Enterprise Admin API key, which the organization's primary owner creates. The key needs the `read:claude_tag` scope, plus `write:claude_tag` if it will make changes.